**Q: I've been looking at ext-apps and ext-auth. Did the MCP extension framework break from what those already did?**

It matched them. SEP-2133, the Model Context Protocol extensions proposal created 2025-01-21, states that its design is consistent with the existing official extensions ext-apps and ext-auth. Both already used the patterns that the SEP specifies in two areas. One is extension identifiers, which have the form `{vendor-prefix}/{extension-name}`, such as `io.modelcontextprotocol/oauth-client-credentials`. The other is capability negotiation, in which clients and servers advertise support through an `extensions` map in their capabilities:

```json
"extensions": {
  "io.modelcontextprotocol/ui": {}
}
```

An empty object means the extension has no settings. The SEP is a Final historical record, and the current MCP specification governs present requirements.